Ending zero data retention (ZDR) for an end customer on Claude Platform means that you stop sending that customer's requests with ZDR. The eligibility mark on their user profile, the `efs_edc_20261119` entry in `policy_attestations`, is a separate decision. Remove it only if the end customer doesn't also have Enterprise Frontier Safeguards through you. If they do have it through you, the mark stays.